A seller may ask why an Etsy draft could not be created, what Etsy requires, or what a listing is missing. One skill in the Claude marketplace plugin Create Listing for Etsy identifies the facts still needed before the listing can be saved as a draft and requests those alone. Its name is missing-facts-check.